**"its address leads to a public host" in `main.log`**

In Claude Desktop on 3P, the `main.log` message "its address leads to a public host" concerns a git plugin marketplace, meaning a `marketplace.json` plugin catalog kept in a git repository. It says that the marketplace entry has no credential and that the entry's server redirects git to a public host. If the marketplace is unpinned, Claude Desktop then installs and updates nothing from it automatically. The same halt applies to an unpinned entry without a credential whose server gives no answer.